**Background agents: resuming after a stop**

Background agents in Claude Code became resumable after a stop in version 2.1.361, released January 6, 2027. The change applied to running agents that the user stops with `x`, with Ctrl+X Ctrl+K, or with a task's Stop button. Once the user sends another message, Claude can resume those agents instead of starting over.